**Q: Honestly, it'd be cheap for us to just do what the cease-and-desist asks. Any downside to giving in fast, per the ip-legal skill?**

There is a downside, even when complying makes sense. The cease-desist skill in the ip-legal plugin of Anthropic's claude-for-legal repository says complying quickly (option A in receive mode) fits when the claim is colorable, meaning a reasonable practitioner would make it on these facts, compliance is cheap, and the fight isn't worth it.

The tradeoff it names is that compliance establishes a concession the sender may point to later, and it may embolden future assertions. To limit that, the next step is to confirm compliance in writing, keep the confirmation narrow, and not concede the sender's broader theory.